An email that quietly moves into another skill looks, from the owner's side, like an email that got lost, and a single loss of that kind is said to undo a week of trust. To prevent it, the inbox-manager skill in Anthropic's Small Business plugin instructs Claude to mention each handoff in the owner's digest. In the skill's worked example for Okonkwo Mechanical, Ray's three handoffs all appear under "handed off," with one line each, so he knows where they went.